Nadia wants Claude to check order status through her own functions, but her prototype stops after the first reply: the model asks for a lookup and nothing answers it.

She needs a manual tool-use agent loop on the Claude API. With the Anthropic Python SDK, each response is appended as an assistant message, and its `tool_use` blocks are collected. If there are none, the loop stops. Otherwise she appends one user message holding a `tool_result` block per call, matched by `tool_use_id`. Here `execute_tool` is her own dispatcher:

```python
for _ in range(6):
    r = client.messages.create(
        model=MODEL, max_tokens=2048, tools=TOOLS, messages=messages
    )
    messages.append({"role": "assistant", "content": r.content})
    calls = [b for b in r.content if b.type == "tool_use"]
    if not calls:
        break
    messages.append({
        "role": "user",
        "content": [
            {
                "type": "tool_result",
                "tool_use_id": tu.id,
                "content": execute_tool(tu.name, tu.input),
            }
            for tu in calls
        ],
    })
```

The `range(6)` caps the number of turns.